**With GetSearchablePDF, I have to convert files one by one, right?**

No. GetSearchablePDF, the Claude marketplace connector that makes scanned PDFs searchable, handles up to 10 files at a time. To use it, you attach a PDF and ask Claude to make it searchable. A panel then appears in the conversation and shows progress. After that, the panel offers a Download button for each file, so every searchable version is retrieved with its own button from inside the chat.